A lecturer in a finance-technology course wants a realistic sample app that shows several AI agents researching an acquisition together, and she wonders whether any company data in it is real. Deal Desk fits her purpose. It is a Claude Managed Agents workshop kept in the `production-ready-agent/` folder of Anthropic's `anthropics/cwc-workshops` GitHub repository, which collects materials from Anthropic-run Code with Claude workshops. The app is a chat-first UI over a multi-agent M&A research team, built on the Claude Managed Agents API. Every company and every financial figure in Deal Desk is fictitious, so her students would be working with invented deals. She should also know its status before assigning it: Deal Desk is workshop sample code, it is not maintained, and it is not accepting contributions.